**My understanding is that you have to pick: either the top Claude models or zero retention, never both. Is that still how it works?**

Eligible organizations can have both through Enterprise Frontier Safeguards (EFS), which is in beta. EFS is Zero Data Retention (ZDR) for Claude's most capable models, Claude Fable 5.2 being one example. Anthropic doesn't retain your prompts and responses.

What does get stored is Sealed Safety Data: prompts, responses, and model reasoning, encrypted in Anthropic's format. It is written to storage that your organization owns, so you supply a bucket of your own. Choose EFS when you want the most capable models and need that Sealed Safety Data to stay in your own cloud account.